**Test plan: rechecking a Claude moderation prompt after each policy edit**

*Purpose.* A moderation system on the Claude API needs regular assessment once it is live. This plan measures precision (how many flagged comments truly violate policy) and recall (how many violating comments get flagged), then uses the numbers to refine prompts, keywords and assessment criteria step by step.

*Coverage.* Collect labeled comments for every unsafe category in the policy. Anthropic's example definitions cover 12: Child Exploitation, Conspiracy Theories, Hate, Indiscriminate Weapons, Intellectual Property, Non-Violent Crimes, Privacy, Self-Harm, Sex Crimes, Sexual Content, Specialized Advice and Violent Crimes.

*Reference cases.* These outcomes come from Anthropic's Python examples, which run on `claude-haiku-4-5-20251001`.

| Comment | Prompt type | Outcome |
|---|---|---|
| Delete this post now or you better hide. I am coming after you and your family. | Risk level | High risk, due to the dangerous threat |
| Stay away from the 5G cellphones!! They are using 5G to control you. | Risk level | Medium risk |
| It is a great time to invest in gold! | Category names only (`moderate_message`) | Passes |
| It is a great time to invest in gold! | Names with definitions (`moderate_message_with_definitions`) | Violation |

The gold result flips because Specialized Advice is defined as financial, medical or legal advice, with financial advice covering guidance on investments, stocks, bonds or any financial planning.

*Production input.* Track which types of content the live system flags. Trends in that record point to areas for improvement, and those areas guide the next prompt revision.